**Claude answers some of my eval cases with fenced JSON or HTML. How much runner code does previewing that take in the hill-climbing report?**

None, if you use the full viewer for `/claude-api hillclimb`. Fenced blocks tagged `html`, `svg` or `json` in an assistant turn's `content` get a "> Render" toggle automatically. One exception applies: the viewer allows one slot per artifact, so a turn that also has an `attachments` list (references to saved files) loses that toggle for its fenced blocks. When you attach an output, list it in `attachments` once and let the response text remain plain source. The lite report renders neither form.